`evaluatedPermission` in Java and PHP, `EvaluatedPermission` in C# and Go, and `evaluated_permission` in the API all name one value on a tool call in Claude Managed Agents (beta). It holds the outcome of the permission check for that call: `allow`, `ask` or `deny`. The value matters especially for custom tools, which are tools that the developer's application executes itself. Since the application does the running, it has to read this value on every custom tool call first and only then decide whether to execute the tool.